An on-call engineer pruning a Python requirements file sees two telemetry packages and can't tell why either is there. He depends on the agent's cloud logs when something fails, so he checks before deleting anything.

Both have a job in the archived riv2025-long-horizon-coding-agent-demo repository. `aws-opentelemetry-distro` at `>=0.13.0` is the AWS Distro for OpenTelemetry (ADOT). It delivers logs to CloudWatch and is required for `logger.info()` output to appear there. `opentelemetry-api` at `>=1.20.0` handles session ID trace propagation.

The first matters especially in `bedrock_entrypoint.py`. Only Python's `logging` module is hooked by OpenTelemetry auto-instrumentation, so `print()` statements in that file reach stdout but never CloudWatch. He keeps both packages and logs with `logger.info()`.